**Does `max_tokens` only cap the text I see?**

*I never set `thinking`, so I figured I could keep the tiny limit from my old prefill setup when moving to Claude Haiku 5.5.*

No. On Claude models where thinking is always on or on by default, thinking tokens also count toward `max_tokens`. Leaving out the `thinking` parameter doesn't avoid this: Claude Haiku 5.5 and Claude Sonnet 5.5 use adaptive thinking, in which Claude determines when and how much to think, when the parameter is omitted. On Claude Opus 5.6, Claude Sonnet 5.6, and Claude Fable 5.2, thinking can't be turned off at all.

A very small limit suited a prefill (a final `assistant` message that Claude continues), because the answer came first. Once the prefill is gone, set `max_tokens` high enough for the whole response, not only the short answer.